**Timeline: how QuickDesign came to handle missing Spy Brands entries**

Spy Brands, the competitor ad library in QuickDesign, is curated and does not hold every brand. The QuickDesign skill describes how the handling of a missing brand has changed across versions.

**v0.5.3: the search fix.** Search gained handling for diacritics and for prefix/suffix wrapping. The queries `flufie`, `myflufie` and `https://myflufie.com` all find `Flufié` as a result. Deployment is not guaranteed on every BFF (the QuickDesign backend service the CLI calls), so the skill still has Claude test a few spellings of an unusual name before treating an empty result as real.

**Before v0.6.0: a dead end.** If `quickdesign spy brands --search "<X>"` returned `[]` for an unindexed brand, nothing further could be done.

**Now: an add path.** `quickdesign spy add` registers the missing brand once the user has confirmed. One call makes the BFF insert the brand row, categorize it with an LLM, and start a first Meta Ad Library scrape lasting about 10 seconds.

**Still open: Ad Library URLs.** The command lists a Meta Ad Library URL among its inputs, but the skill says to avoid it for now. The BFF's `extractPageId()` parser doesn't extract `view_all_page_id` from query strings cleanly, and passing the whole URL has been observed to produce garbage entries in which the URL becomes the slug. Claude instead parses out the `view_all_page_id=...` value itself and passes just the numeric ID.

**Still open: removal.** Until `spy remove` ships, a misadded brand requires manual cleanup.